Ingrid builds tooling for a research lab that runs self-hosted agent sessions. She wants to remove one of the built-in tools from her worker and add a custom one of her own, without rewriting the rest.

In the Anthropic TypeScript SDK, `client.beta.environments.work.worker(...)` accepts the same tool type as `client.beta.messages.toolRunner`, so the defaults can be filtered or extended. Its `tools` option is a factory, a function called once per claimed session with that session's tool context:

```ts
import { betaZodTool } from "@anthropic-ai/sdk/helpers/beta/zod";
import { betaAgentToolset20260401 } from "@anthropic-ai/sdk/tools/agent-toolset/node";

client.beta.environments.work.worker({
  // ...
  tools: (ctx) => [...betaAgentToolset20260401(ctx).filter((t) => t.name !== "grep"), myZodTool],
});
```

This example, from the Vercel demo in Anthropic's claude-quickstarts repository, builds the default toolset from the context `ctx`, drops `grep`, and appends `myZodTool`, a custom tool that stands in for Ingrid's own.